**Q: We've wired several integrations into Claude already. My understanding is that the Zoho People connector can write data as well as read it, so long as permissions allow. Correct?**

That is correct. The Claude Marketplace listing for the Zoho People MCP connector says: "With the required permissions, it can create, update, and manage employee and HR records." The connector, also called the Zoho People MCP Server, lets AI assistants work with employee and HR data through natural language, and that work extends to adding new records and changing existing ones. The condition matters: the listing ties creating, updating and managing records to the connector having the required permissions, so those abilities depend on the permissions being in place.